An editor extension refreshes its agent's plugins whenever a file in the plugin folder changes. Its author, Wen, worries about long sessions: she does not want a routine refresh to throw away the prompt cache that the session has built up.

Version 0.3.268 of the TypeScript Claude Agent SDK added a setting for this. The `reload_plugins` control request gained `hold_on_cache_impact`, which holds a reload that would invalidate the session's prompt cache. In TypeScript it is called on the `Query` object in this form:

```ts
Query.reloadPlugins({ holdOnCacheImpact: true })
```

The two spellings belong to two layers: `hold_on_cache_impact` is the name in the control request, and `holdOnCacheImpact` is the option passed to `reloadPlugins`. Wen passes the option from her file watcher, knowing that a cache-invalidating reload is held.